Over a year, a fintech team's instructions file for Claude Code has swollen to 600 lines. Each engineer added a paragraph on the theory that extra context can't hurt, so mobile styling notes now sit beside database tips and an essay on the project's history.

Extra lines do have a cost. Claude Code loads `CLAUDE.md`, the project's instructions file, into every session. Each line therefore takes a little of Claude's attention on every task, whether the line is relevant or not, and the styling notes ride along even on a database fix.

The file works best when it is short and holds only what Claude couldn't work out from the code itself. Anthropic's guidance for Claude Code recommends staying under 200 lines, so this team has more than 400 to remove.